**Q: We're moving a PHP app to the current Anthropic SDK. The server has a logged-in profile and federation variables. Will the credential it picks change?**

It can. The Anthropic PHP SDK before 1.0 tries the active profile ahead of Workload Identity Federation. Current SDKs follow the `ant` CLI's order without its cloud platform steps: API key, auth token, named profile, federation environment variables, and finally the active or default profile on disk. With no key, token or named profile set, your old build uses the active profile and the upgraded one uses federation.

The Python SDK before 2.0 and the TypeScript SDK before 1.0 share the older behavior. TypeScript before 1.0 also tries a `default` profile ahead of federation.